**Which starting models drop assistant prefills and `output_format` for Claude Sonnet 5.6?**

Assistant prefills, tool input parsing, beta headers, and the `output_format` parameter appear on only some Claude Sonnet 5.6 migration checklists.

| Step | Starting models |
| --- | --- |
| Replace assistant prefills | Claude Sonnet 4.5, Claude Sonnet 4, Claude Haiku 4.5 |
| Check how tool input is parsed | The same three |
| Remove beta headers that aren't needed | The same three |
| Replace `output_format` | Claude Sonnet 4.5, Claude Haiku 4.5 |

Claude Sonnet 4.6 and the 5-series starting models have none of these four steps.